**`process_tool_call(tool_name, tool_input)`**

`process_tool_call(tool_name, tool_input)` is the dispatcher in the Claude Cookbook customer service agent recipe (April 3, 2024, Python, Claude API): it routes each tool call from Claude to the matching local function. An if/elif chain compares the tool name, and the argument is taken from the input dictionary.

```python
def process_tool_call(tool_name, tool_input):
    if tool_name == "get_customer_info":
        return get_customer_info(tool_input["customer_id"])
    elif tool_name == "get_order_details":
        return get_order_details(tool_input["order_id"])
    elif tool_name == "cancel_order":
        return cancel_order(tool_input["order_id"])
```